**Question:** I'm just getting started with single-cell ATAC data and I use Anthropic's Bio-Research plugin. Is there anything in it that walks through this kind of analysis, or is it only about connecting to databases?

**Answer:** There is a walkthrough. The Bio-Research plugin, in Anthropic's knowledge-work-plugins GitHub repository, has a scvi-tools skill, and that skill includes a reference file at `bio-research/skills/scvi-tools/references/atac_peakvi.md`. The file covers single-cell ATAC-seq (scATAC-seq) analysis with PeakVI, a deep generative model for such data, and it uses the model for three purposes: dimensionality reduction, batch correction and differential accessibility. Its steps include loading a peak-cell matrix, quality control, peak selection, model training, clustering, differential accessibility testing and peak annotation. The plugin can be used with Cowork or installed directly in Claude Code.